**Finding the cause of an unexplained MCP tool failure**

Some failures in an MCP tool are ones the author never anticipated, so no `except` clause handles them and no `ToolError` message describes them to Claude. A developer still needs a way to learn what happened. With version 2 of the MCP Python SDK, that information is kept: the SDK takes each exception the tool left uncaught and writes it out for later inspection. The place to look when diagnosing these failures is the MCP server's log.